How many agents may one agent-written script launch in total? On self-hosted Claude Managed Agents, that number determines the size of a dynamic workflow run (beta), and it is 1,000 unless you change it. It is separate from how many agents work at the same time. To shrink new runs, open the server's settings file, reduce `workflows.max_agents_per_run`, and apply the change.